To learn how the pieces connect, a student building a campus lost-and-found helper needs something to sit at the far end of her tunnel, and she has written no server yet.

MCP tunnels on Claude Platform (research preview) need at least one reachable MCP server, and a minimal Python sample is enough for testing. She saves it as `mcp-tunnel/hello_server.py`:

```python
from mcp.server import MCPServer

mcp = MCPServer("hello-server")


@mcp.tool()
def hello(name: str = "world") -> str:
    """Say hello to someone."""
    return f"Hello, {name}!"


if __name__ == "__main__":
    mcp.run(transport="streamable-http", host="0.0.0.0", port=9000, stateless_http=True)
```

It exposes one tool, `hello`, on port 9000. She appends it under `services` in `docker-compose.yaml`:

```yaml
  hello-mcp:
    image: python:3.13-slim
    working_dir: /app
    volumes:
      - ./hello_server.py:/app/hello_server.py:ro
    command: sh -c "pip install --quiet mcp && python hello_server.py"
    restart: unless-stopped
```

The container installs the `mcp` package and then starts the script. In the proxy configuration, the route `echo: http://hello-mcp:9000` under `routes` points at it, and she can replace that route when her real server exists.